A logistics company wants an agent that keeps reworking weekly fleet reports until they meet a written quality bar. One of its teams builds on AWS, another on Google Cloud, and a third calls the Claude API directly. The architect needs to know whether all three can use the same capability and how mature it is.

The capability is defining outcomes in Claude Managed Agents. An outcome describes the end result and how to measure its quality, and the agent iterates toward it. Outcomes are a beta feature, and the beta header is `managed-agents-2026-04-01`.

All three teams are covered, each at beta status:

- Claude API: beta
- Claude Platform on AWS: beta
- Claude Models on Google Cloud (Anthropic managed): beta

In the Python SDK, the session calls sit in the beta namespace: `client.beta.sessions.create` creates the session, and `client.beta.sessions.events.send` delivers the `user.define_outcome` event that starts the work.